Zoom RTMS, which streams meeting data over a signaling (control) WebSocket and a media (data) WebSocket, supplies the two URLs from different places. The signaling WebSocket URL comes from `server_urls` in the webhook payload. The media WebSocket URL comes from the signaling handshake response, in the field `media_server.server_urls.all`. The Zoom plugin for Claude records both locations in its RTMS connection architecture reference in anthropics/knowledge-work-plugins.